On Monday morning an operations analyst at a publishing house checks her company's log of occasions when Anthropic staff read its stored Claude content. Nothing appears for that morning, and she asks whether an empty log proves that nobody has looked, and why routine machine handling of the company's requests never shows up.

Two limits of Anthropic's Access Transparency feature explain what she sees. Its events, which record reads of retained Claude Messages API and Claude Code content by Anthropic personnel, arrive within 2 business days, so a read made that morning might not be listed yet. The events also cover access by people, and automated processing is outside what they record.

To judge Monday's activity, she checks the Compliance API Activity Feed again after 2 business days have passed, looking for `anthropic_access` events and reading them as a record of human access only.